**Options for Claude on AWS: what's the list?**

Anthropic's webinar "Enterprise Transformation with Claude on AWS: Paths to Production" lays out four:

1. Build on Claude Platform on AWS, which offers the full Anthropic API with AWS handling billing and sign-in.
2. Build on Claude on Amazon Bedrock, where AWS serves Claude.
3. Roll out Claude Enterprise in AWS Marketplace, the full product billed through AWS.
4. Deploy Claude Desktop on Amazon Bedrock, the desktop app pointed at your own Bedrock.

The webinar describes the first two as paths to build on, the third as a product to roll out, and the fourth as an app to deploy.